**Q: I got pulled into a meeting halfway through the last Claude Tag setup step and closed the tab. Did everything I picked get saved? And how do I know when it's actually live?**

Your Slack workspace pairing is saved, but the choices you made on the launch step are not. Return to `claude.ai/admin-settings/claude-tag`, click **Resume setup**, and make those selections again.

Claude Tag goes live when you click **Launch Claude Tag**. That turns it on, and from then on Claude answers mentions in the workspace you paired. The setup page confirms with **You're set**, and clicking **Done** opens the Claude Tag admin page. Leaving the setup page is also the way to stop deliberately before launching.